Limited network access and permission for package managers and MCP servers can be combined in one Claude Managed Agents cloud environment. Each permission has its own boolean flag, placed beside the limited network type. The flags are `allow_package_managers` and `allow_mcp_servers`, and they belong to a `networking` entry with `'type' => 'limited'` in a config whose own type is `cloud`. With the Anthropic PHP SDK:

```php
$environment = $client->beta->environments->create(
    name: 'my-dev-env',
    config: [
        'type' => 'cloud',
        'networking' => [
            'type' => 'limited',
            'allow_package_managers' => true,
            'allow_mcp_servers' => true,
        ],
    ],
);
```